**Q: We cover several sectors. Which extra columns does the comps-analysis skill suggest per industry, and do we have to include them?**

They are optional. The comps-analysis skill in Anthropic's financial-services repository says to add industry-specific metrics only if they are critical to the analysis, because most comparable company analyses work fine with just the core metrics. Its suggestions, to be added if relevant, are:

- Software/SaaS: ARR (annual recurring revenue), Net Dollar Retention, Rule of 40
- Financial Services: ROE (return on equity), Net Interest Margin, Efficiency Ratio
- E-commerce: GMV (gross merchandise value), Take Rate, Active Buyers
- Healthcare: R&D/Revenue, Pipeline Value, Patent Timeline
- Manufacturing: Asset Turnover, Inventory Turns, Backlog